Wiping Claude Code's state for every project on a machine does not require one purge per path. A single run can cover them all, with one consequence to know in advance: the prompt history file, `history.jsonl`, is deleted whole rather than filtered for matching lines. To do this, give `claude purge` the `--all` option where the project path would normally go.

```bash
claude purge --all
```